Before switching traffic over, the owner of a bike-repair chat assistant wants proof that keyless authentication works. Her plan is to run a quick test from her laptop.

The test has to run where the workload runs. In the file-based setup of Workload Identity Federation with Idira Secure Workload Access (SWA), spiffe-helper writes the workload's identity token (a JWT-SVID) to a file there, and the federation environment variables are set there. This Python SDK call is enough:

```python
import anthropic

client = anthropic.Anthropic()
message = client.messages.create(
    model="claude-opus-5-6",
    max_tokens=1024,
    messages=[{"role": "user", "content": "Hello, Claude"}],
)
print(next(block.text for block in message.content if block.type == "text"))
```

Two things confirm success: Claude replies, and the **Authentication events** tab in the Claude Console shows a successful exchange. A reply with no exchange means the SDK used another credential, so unset `ANTHROPIC_API_KEY` and `ANTHROPIC_AUTH_TOKEN` and retry.